# Review Comments: MCP Tunnel Launch Plan

These comments review a plan to deploy an MCP tunnel on Claude Platform (research preview) to Kubernetes. "Upstream MCP server" means a server behind the tunnel, and the proxy and cloudflared are components of the deployed tunnel stack.

> "Skip auth on the MCP servers; the tunnel already authenticates."

Please change this. Transport authentication is one layer. Requiring OAuth on every upstream server, per the MCP authorization spec, gives defense in depth and permits user-level authorization at the data layer.

> "Expose all tools on each server in case we need them later."

Trim each server to the tools and data its purpose calls for.

> "Admins sign in to the Claude Console without SSO."

The Console is where tunnels, federation rules and service accounts get changed. Turn on SSO so that our identity provider's session controls cover those admins.

> "No egress rules for the tunnel pods."

Add a NetworkPolicy. The proxy and cloudflared should reach only the destinations in the tunnel network requirements. Had this been Docker Compose, host firewall rules would do the job.

> "Deploy the proxy image unpinned and check logs when something breaks."

Pin images by SHA-256 digest and assign someone to follow new proxy releases. Logs need active monitoring: alert on warnings, errors and unusual traffic patterns from the stack.